**`MyWrapper/` template files for a C++/CLI wrapper**

`MyWrapper/` is the template folder for a C++/CLI wrapper in the Zoom plugin's UI Integration Guide for Zoom Video SDK Windows, in Anthropic's knowledge-work-plugins repository. It has four files:

- `MyWrapper.h` holds the managed ref class definition, the class that C# uses.
- `MyWrapper.cpp` holds the implementation.
- `NativeCallbacks.h` holds native callback classes that use `gcroot`, a reference that keeps the .NET garbage collector from moving or collecting a managed object while native code holds it.
- `Stdafx.h` is the precompiled header.